A developer on a warehouse-inventory bot wants Terraform to authenticate the same way on every machine, so he considers writing his secret straight into the configuration. His team also saves plans so that a colleague can review them before applying.

That combination would expose the secret. With the beta Anthropic Terraform provider on the Claude API, API keys and tokens belong outside the `provider "anthropic"` block, because a saved Terraform plan would hold them. The block stays free of secrets:

```hcl
variable "organization_id" {
  type = string
}

provider "anthropic" {
  organization_id = var.organization_id
}
```

The credential arrives from elsewhere: `ant auth login` at a terminal, or a Workload Identity Federation profile chosen with `ANTHROPIC_PROFILE` in a pipeline. If only an API key works, the provider picks it up from an exported `ANTHROPIC_API_KEY`.